A credit analyst stress-tests indebted holdings by copying one spreadsheet tab per downside case. Claude with the Databricks connectors can handle a covenant breach risk assessment as a sequence of calls. In Claude Academy's example private equity firm, Claude might proceed this way:

1. Use Genie, the Databricks plain-English-to-SQL interface, to identify portfolio companies with debt, focusing on leverage above 4x.
2. Call `calculate_normalized_ebitda()` for each high-leverage company to set a baseline.
3. Run `estimate_debt_capacity()` for each company with 15%, 20% and 25% decline scenarios.
4. Use Genie again on historical financials to find companies with deteriorating working capital trends.

Both functions are Unity Catalog functions belonging to the example firm, meaning custom code that an organization creates in its own workspace. Another firm would rely on functions it has defined itself.